**Reviewing a desktop driver: fields or methods?**

During code review of a Claude desktop driver in TypeScript, look at how each tool is declared. A property that is assigned an arrow function needs rewriting, whichever tool it implements. The beta computer toolset expects the form shown here for `key`, an ordinary method marked `protected override async` on a subclass of `BetaAbstractComputerToolset20260801`. The `display` field holds the developer's own desktop controller.

```typescript
protected override async key(
  ctx: BetaToolsetCallContext,
  input: BetaComputerKeyInput
): Promise<void> {
  await this.display.press(input.text, input.repeat ?? 1);
}
```